A controls engineer notices that a record arrived with one field blank and asks whether the next step will treat the blank as nothing to report.

In Claude for Manufacturing (anthropics/claude-plugins-official), every field in a handoff contract, the file that fixes the data passed between skills, declares what the consuming skill does when it is absent. Three behaviors are permitted and no others. With Required, the consumer blocks and says which field is missing and which skill should supply it. With Degrades, it proceeds and states the limit in its output, in words. Optional marks a genuinely additive field whose absence needs no comment. "Guess" and "default silently" are not permitted. Per `absent-is-not-zero.md`, an absent field is never read as a zero, an empty list, or a clean result.